**Q: First week on this team, and I inherited a Claude Enterprise MCP tunnel that runs on Docker Compose through our forward proxy. Where can I see whether Anthropic let the tunnel client in?**

A: The tunnel client's log tells you. Change to the install's deployment directory and run:

```bash
docker compose logs tunnel-client | grep -E "relay authenticated|at capacity"
```

A `relay authenticated` line shows that Anthropic accepted the connect token. In a good result, those lines list your route names and no `at capacity` line appears. Any other output means that the connection needs troubleshooting. Follow the log check with a tool call through the tunnel. This check doesn't show whether the client uses the forward proxy, because a client that connects directly to Anthropic passes it too. The tunnel client's `doctor` command shows that.